**`id` or `vault_credential_id` after deleting a credential?**

*Our code reads `id` from the response when we delete a vault credential with the Claude API. That's the standard field for this, isn't it?*

It is the deprecated one. In the `BetaManagedAgentsDeletedCredential` object that the beta Delete a Credential endpoint returns as confirmation, `id` is marked deprecated, and code should read `vault_credential_id` instead. Switching won't change the data you get, since `id` always has the same value as `vault_credential_id`: the unique `vcrd_...` ID of the deleted credential. A response shows both side by side:

```json
{
  "id": "vcrd_011CZkZEMt8gZan2iYPQfSkw",
  "type": "vault_credential_deleted",
  "vault_credential_id": "vcrd_011CZkZEMt8gZan2iYPQfSkw"
}
```

Update the field name wherever your code parses this response.